**I'm new to async tools on the Claude API. What can I put in `status` on a tool result, and how does it relate to `is_error`?**

A `tool_result` block's `status` takes one of three values. `running` says the call is still going and will accept more results. `completed` says the call has ended, which is also what a block with neither `status` nor `is_error` means. `failed` says the call ended with an error, and it's equivalent to `is_error: true`. Async tools rely on `running`: sent as a custom tool call's first result, it lets you deliver the output later.

```json
{
  "type": "tool_result",
  "tool_use_id": "toolu_01",
  "content": "Started job 12. The tests are still running.",
  "status": "running"
}
```